**Reading the calendar: dates and windows in the Acme Insurance desk procedure**

Several rules in Section 9 of the fictional Acme Insurance manual, part of the desk_agent eval in anthropics/claude-cookbooks, depend on where a date falls. Step 9.9 scores fraud from the section 5.1 table using only indicators the claim file supports, and it fixes two conventions. A day count is the number of calendar days between two dates, so June 1 to July 1 is 30 days. A window of N months ending on the date of loss opens on the same calendar day N months earlier and closes the day before the loss.

**36 months before the loss.** The prior claim frequency window opens. It counts this policyholder's ledger rows with status "paid" and a loss date inside the window. The current claim and claims closed without payment stay out.

**12 months before the loss.** The repair shop window opens. It counts rows for any policyholder at the shop on this estimate that carry SIU flag Y. The full shop name has to match, since similarly named shops are different businesses.

**The 30-day indicator.** Two kinds of date count: policy inception and "limits increased" entries in the change log, each counted from the date printed. A reinstatement is ignored.

**The day before the loss.** Both month-based windows close.

**The rental period.** Step 9.7 pays rental only with a rental endorsement on the policy. Payable calendar days start at the later of rental pickup and delivery to the shop, and stop at the earlier of rental return and repair completion or settlement; May 3 to May 10 is 7 days. They are paid at the lower of the billed rate and the daily limit, capped at the aggregate limit.